**Q: What's the difference between Connectors and Skills in the Claude add-ins for Office? I keep seeing both terms.**

They extend Claude in two different directions. Claude for Excel, PowerPoint, Word, and Outlook, together called the Claude for M365 add-ins, can use both.

Connectors bring in external context. They link outside tools, such as a financial data provider, so Claude can draw on more than the file or email you have open.

Skills are reusable task recipes. Claude applies a relevant one automatically based on what you're doing, or you can pick one yourself, such as `/deck-check` in PowerPoint.

If Claude lacks information that lives in another tool, look at Connectors. If you want a task handled by a repeatable recipe, look at Skills.